A library patron who doesn't use a mouse reports that she can't reach the "Reserve" button in the catalog card that appears in her Claude chat. Another says the pale gray due dates are unreadable, and the book covers have no descriptions. Noor, the library's developer, needs a standard to fix against.

The card is an MCP App, an interactive interface shown in Claude's conversational flow, and Claude's design guidelines state that such an app must be usable by everyone. They ask for four things: high contrast at WCAG AA minimum, support for keyboard navigation, text alternatives for visual content, and testing with assistive technologies.

Noor raises the due dates' contrast to at least WCAG AA, makes every control reachable and operable by keyboard, and writes a text alternative for each cover image. Before releasing the update, she tests the card with assistive technologies.